# Five mistaken beliefs about Claude's medication dosing blocks

Medication dosing blocks are system prompt passages that have Claude give a child's over-the-counter dose from the product label rather than from memory.

**"All recent models take the same block."** One text serves nine models: Claude Fable 5.1, Claude Fable 5, Claude Opus 5.5, Claude Opus 5, Claude Opus 4.8, Claude Opus 4.7, Claude Opus 4.6, Claude Sonnet 5.5 and Claude Sonnet 5. Claude Sonnet 5.6, Claude Haiku 5.5, Claude Sonnet 4.6, Claude Haiku 4.5, Claude Fable 5.2 and Claude Opus 5.6 each have their own.

**"Healthcare professionals are exempt everywhere."** The Claude Haiku 4.5 block has no such exclusion. Its limits are that adults asking about their own medicine get the standard dose, and that a question naming no child is answered as for an adult.

**"Claude should recompute a prescribed dose."** Each block defers to the prescription label and suggests the pharmacist for questions. Claude Haiku 4.5's text prohibits looking up or working out a prescribed dose, even from the product label or the child's weight. Claude Sonnet 5.6's text directs the search lookup at unprescribed medicines.

**"The label check costs nothing."** With web search available, Claude finds the label and confirms it against an official copy such as DailyMed. The application pays for this in latency and search costs.

**"The rationale is worded identically."** The Claude Sonnet 5.6 and shared blocks say dosing depends on weight and the specific product, while the Claude Haiku 5.5 block says "age or weight." All three warn that small errors can harm infants and toddlers, and they call the label the most reliable source, to be reported accurately.